**The availability gap a release pipeline can cause**

A pipeline that pushes builds to an organization-owned plugin in Claude Enterprise can leave members with no plugin for the length of a content scan, and beyond it if the scan fails. The cause is that, with content scanning on, an unpinned plugin normally switches to a version uploaded through the Plugins API straight away; such a version is said to be served at once. Publishing works differently: once a member's or administrator's publish into the plugin goes through, that version becomes the served one and the plugin is pinned to it.